# Choosing between `ant apply`, an SDK and raw REST for Managed Agents

Claude Managed Agents (beta) can be reached in three ways, and all of them end at the same place: the REST endpoints are the underlying API that both the `ant` command-line tool and the SDKs drive.

**For defining agents and environments, start with files.** Most users should write agents and environments as files kept in version control and sync them with the CLI command `ant apply`.

**For application code, use an SDK.** Every Managed Agents resource sits in the beta namespace. Python and TypeScript reach it through `client.beta.*` and use matching method names, while Go uses `client.Beta.*` and renames `create` to `New` and `retrieve` to `Get`. If code has to manage agents directly, Python and TypeScript offer `client.beta.agents.create`, `retrieve`, `update`, `list` and `archive`, plus `agents.versions.list` to see an agent's versions. No `delete` exists for agents. The SDK also supplies `anthropic-beta: managed-agents-2026-04-01` on calls for agents, environments, sessions, vaults, deployments and deployment runs.

**For a hand-written HTTP client, supply the headers yourself.** Each request needs `anthropic-version` (for example `2026-10-21`) and an API key. The key goes in `x-api-key` or in `Authorization: Bearer <key>`, and Bearer is what SDK releases sending `2026-10-21` use. An agent request looks like this at the header level:

```
anthropic-version: 2026-10-21
x-api-key: <key>
anthropic-beta: managed-agents-2026-04-01
```

A project can combine these routes, for example by syncing its agent and environment files with `ant apply` and creating sessions from Python with `client.beta.sessions.create`.